# The `SpendLimitIncreaseRequest` object

When the Claude API's Deny Spend Limit Increase Request endpoint succeeds, it returns a `SpendLimitIncreaseRequest`, the record of one request for a higher spend limit. The object has ten fields, which fall into four groups.

Identity comes first. The `id` field is a string, and `type` holds `"spend_limit_increase_request"`.

A second group describes the submission. The `actor` field says who submitted the request, and `created_at` is a date-time string. The `period` field names the spend limit period and takes one of three values: `"daily"`, `"weekly"` or `"monthly"`.

The outcome forms the third group. A request's `status` is `"pending"`, `"approved"` or `"denied"`. Three nullable fields accompany it. The `resolution` field tells how the request was resolved and stays `null` for as long as the request is pending. The `resolved_at` field is a date-time string or `null`. The `resolved_by` field identifies who approved or denied the request, or is `null`. The two people fields are easy to confuse: `actor` is the one who asked, and `resolved_by` is the one who decided.

The last group has a single member, `spend_summary`, which is either `null` or a `SpendSummary`. A `SpendSummary` is the per-member row of the effective-limit report served by `GET /spend_limits/effective`. It has nine fields of its own: `actor`, `amount`, `auto_raise`, `currency`, `period`, `period_to_date_spend`, `scope`, `source` and `spend_limit_id`. The names `actor` and `period` therefore occur at two levels, once on the request and once inside the summary, and code that flattens the object needs to keep them apart.